**Ground-truth isolation**

Ground-truth isolation keeps an eval's reference answers, rubrics and expected outputs in the grader only, out of reach of the model under test. For a Claude-powered app, four paths must be closed. The material cannot be in the system prompt, in a tool result the model can read, in a file its code-execution or bash tool can open, or in a fixture its container mounts. The isolation is set up before hill-climbing, the loop of changing the app and re-scoring it.